# Handover letter: the weekly plugin audit script

Hello Tomás,

You are inheriting our review of plugins, the packages that extend Claude for members of our Claude Enterprise organizations. The script uses the Plugins API through the Python SDK and takes its key from `ANTHROPIC_API_KEY`:

```python
client = anthropic.Anthropic()

plugins = client.organization.plugins.list(owner_type="organization", limit=20)

for plugin in plugins:
    print(f"{plugin.id}: {plugin.name}")
```

The output covers marketplaces that the organization itself owns, with the newest plugins at the top. Please don't read `limit=20` as a cap. It is the page size, and the loop keeps pulling pages until the list ends.

Each record offers more than the script prints. For who owns a plugin and who can use it, I check `owner`, `marketplace_id`, `created_by`, `organization_installation_preference` and `organization_installation_preference_inherited`. For what it contains, I read `reach`, the `status`, `assessment` and `reason` in `content_scan`, and `components`. Each component has a `type` (a `skill` or an `mcp_server`, for instance), a `name` and a `description` that may be null.

Our key carries `read:org_audit`, the read-only scope built for security-audit integrations. That single key reads all Plugins API `GET` endpoints as well as the User management and Compliance API read endpoints. You can't write with it or validate a marketplace.

Handle it carefully anyway. It can download the files of plugins in members' personal marketplaces. It is also bound to our parent organization, so adding the `organization_id` query parameter extends those downloads to any organization under the parent that has Plugins API access. A parent-bound `read:compliance_org_data` key has the same reach while the Compliance API is on. The Compliance API Activity Feed can record a download but won't necessarily do so.

Regards,
Wen